The founder of an interactive fiction game switches to having Claude's API remember each story on the server. Since requests now carry a single player move, she forecasts a smaller bill, expects more headroom under her limits, and plans to delete her prompt caching code.

All three assumptions need correcting. Message threads (beta, header `message-threads-2026-08-12`) on the Claude Messages API do not change pricing, and they do not change rate limits. What they offer is small requests and a lower, steadier time to first token as the story grows.

Threads also cache nothing on their own. A cache breakpoint is a position that the developer marks for prompt caching, and she still chooses those positions just as she would without a thread, although some caching limits differ inside one. Her caching code should stay, and her forecast should not count a discount for using the `thread` field.